The GitHub MCP server does not work with GitHub Enterprise Server (GHES) instances, and so it is listed as not supported when Claude Code is used with GHES. Other features, among them cloud sessions, Code Review, teleport sessions, and plugin marketplaces, do work with a GHES instance on Team and Enterprise plans.